**Q: Quickest way to check my RevenueCat project config from Claude Code?**

Run the status command from the RevenueCat plugin:

```
/rc:status
```

It returns a quick overview of your project configuration. The overview includes counts and health indicators for four kinds of objects in your RevenueCat in-app purchase backend: apps, products, entitlements, and offerings. `/rc:status` is one of the plugin's four slash commands, and the plugin's Claude marketplace listing suggests it as a prompt to try when you want to see your project overview. If you have a specific subscription or purchase problem to diagnose, the plugin has a separate Troubleshooting agent that checks product configuration, entitlement wiring, and webhook setup.